Renaming or relocating a bucket isn't possible after a platform creates it for Enterprise Frontier Safeguards (EFS) on Google Cloud, and the name has to be globally unique, so settle both values first. EFS is in beta. You write them in Terraform alongside the endpoint group:

```hcl
us = {
  name           = "YOUR_BUCKET_US"
  location       = "us-west3"
  endpoint_group = "us"
}
```

Every region you chose gets a block like this inside the `buckets` map of `main.tf`.